A support engineer is on call when a query fails with an error message she has never seen, and she wants an explanation grounded in official material. Her company runs VillageSQL, which is MySQL with extensions. The `vsql-docs` skill, one of three skills in the VillageSQL Skills plugin on the Claude marketplace, is intended for this. It answers a VillageSQL question from the published documentation at villagesql.com/docs. Its description says to use it when a user asks how a VillageSQL feature, extension, SQL statement, system variable or error message works. Her puzzling error is one such case, and so would be a later question about what a particular system variable does.